Some teams want a GitHub pull request to need just its author when Claude's review passes, and a second person otherwise. Claude Approvals offers a starter policy that usually produces this result after enforcement, named "Let Claude approve when Code Review passes". A passing review does not lighten the requirement for changes under `.claude/`. For pull requests outside the passing case, one person besides the author is usually needed.